**Hi! Building my first router over the Claude API. When turn 8 goes to a different model than turn 7, do I need a "clean" payload for it?**

No cleanup is needed. Send the new model the same `messages` array you would have sent the old one, with every thinking block still in place. Keep the beta header and the `block_binding` field on the request too; don't toggle them per model. The API accepts the `block_binding` object wherever the request's `thinking` type allows it, which is `adaptive` on models that check thinking blocks.

There is a single permitted difference in `messages`. If the target model doesn't accept mid-conversation `role: "system"` messages (Claude Sonnet 5 is one), omit those from its requests only, while your stored history keeps them.